**Two ways to pass the task when dispatching to a self-hosted environment**

The task for a new Claude Code cloud session on your own runners can be a positional prompt, as in `claude -p "<prompt>" --environment <environment-id>`. Someone working from a terminal can supply it as the description given to `--cloud` instead. Non-interactive runs don't have that second option, because a `--cloud` description next to `--environment` is rejected there. A session ID or URL on `--cloud` is refused in that combination too, and `--cloud` with nothing after it counts as if it were absent. These rules cover `--environment` (v2.1.224 or later) for self-hosted environments, a Team and Enterprise public beta.